Brian Irving, Chief Marketing Officer at Lyft, is quoted in Anthropic's case study on brand.ai, a brand management platform built on Claude. He said brand "has always been important but incredibly manual, time consuming and expensive work, especially at a global scale." His verdict on the product was, "Brand.ai is the first tool I've seen that actually understands the brand and culture and powers better, faster work for marketers and partners."